MIT is the license that covers Anthropic's demo applications for the Claude Agent SDK. The code is offered as-is and exists to demonstrate the SDK, through examples such as Hello World, Email Agent and Research Agent. Anyone trying it should keep it to local development, since production and large-scale use are not intended. All of this sample code is in the GitHub repository `anthropics/claude-agent-sdk-demos`.